**Labeling, relabeling and unlabeling a session in Python**

A saved Agent SDK session can carry a short label, and that label can be replaced or removed at any time: whichever value was written last takes effect, which makes repeated writes safe. In the Python Agent SDK (`claude-agent-sdk`), the synchronous function that does this is `tag_session(session_id, tag, directory=None)`. A string sets the tag, and `None` removes it. Without a `directory` argument, the lookup covers all project directories.

```python
from claude_agent_sdk import tag_session

session_id = "550e8400-e29b-41d4-a716-446655440000"
tag_session(session_id, "needs-review")  # set
tag_session(session_id, None)            # clear
```